When Claude is connected to a Hive workspace, sign-in goes through the user's Hive account, and the workspace permissions already in place are respected. Both points are claims made on the Claude marketplace page for the Hive plugin, the plugin that lets Claude find and update projects, approvals and other records in Hive.